# How to answer an elicitation and a sampling request together in an MCP client

Multi Round-Trip Requests (MRTR), part of the 2026-07-28 Model Context Protocol (MCP) specification, lets a server reply to a client request with `inputRequests`, a map of things the client must supply before retrying. One map may combine different request kinds, so a client should handle each entry according to its `method`.

**1. Read the entries.** Suppose the map has two keys. Under `github_login` the method is `elicitation/create`; under `capital_of_france` it is `sampling/createMessage`.

**2. Handle the elicitation.** Its params set `mode` to `"form"`, give the `message` "Please provide your GitHub username", and include a `requestedSchema` describing an object with a required string property `name`. Prompt the user and collect a value that fits the schema.

**3. Handle the sampling request.** Its params include `messages`, `systemPrompt` and `maxTokens`, and can include `modelPreferences` with `hints`, `intelligencePriority` and `speedPriority`. Obtain the model's reply to the messages, which here ask for the capital of France.

**4. Assemble `InputResponses`.** Reuse the server's keys, and put the result for each request under its own key:

```json
{
  "github_login": {
    "action": "accept",
    "content": { "name": "octocat" }
  },
  "capital_of_france": {
    "role": "assistant",
    "content": {
      "type": "text",
      "text": "The capital of France is Paris."
    },
    "model": "claude-3-sonnet-20240307",
    "stopReason": "endTurn"
  }
}
```

The first value is an `ElicitResult` with `action` and `content`. The second is a `CreateMessageResult`, which reports `role`, `content`, `model` and `stopReason`.

**5. Retry.** Send the original request again with these responses included.